Amazon Bedrock's own entry for per-message effort, which is not the same as the `bedrock-runtime` entry, names fewer models than any other platform. One Fable, one Mythos and one Opus model appear on it: Claude Fable 5.1, Claude Mythos 5.1 and Claude Opus 5.5. Sonnet and Haiku models are absent altogether. For the three that are covered, the Messages API accepts an effort-only `system` message in beta to set a new effort level for later turns.